A container that runs one session on a self-hosted Claude Managed Agents server should be able to act on that session and no other. The credential with that scope is the work item's secret, because the server limits it to the one session. An environment key reaches further: it is valid for all sessions in the environment. For that reason, production session containers receive the work item's secret and are never given `ANTHROPIC_ENVIRONMENT_KEY`.